When the input you send to the Claude API is larger than the model's entire context window, before any output is counted, the request is rejected. No model is exempt, including Claude 4.5 models and newer. The failure arrives with status 400, error type `invalid_request_error`, and the text "prompt is too long". Estimating usage beforehand with the token counting API helps you stay within the limit.